**Am I right that `claude --debug` is the way to see whether my plugin's hooks are running?**

Yes. Phase 7 of `/plugin-dev:create-plugin`, the guided plugin-building workflow in Anthropic's plugin-dev plugin, recommends that command for seeing hook execution when you test a Claude Code plugin:

```bash
claude --debug
```

Hooks are the plugin's event-driven automation, and the workflow's checklist asks you to confirm that they activate on events. For MCP (Model Context Protocol) integrations, the recommendation is a different one: use `/mcp` to verify the servers and their tools. So `claude --debug` is the check for hooks, and `/mcp` is the check for MCP servers.